A developer ships a code-analysis tool that runs on many colleagues' machines. Results vary with each person's Claude Code settings files, and his workaround has been asking people to rename those files before every run.

The TypeScript Agent SDK makes the renaming unnecessary. The `settingSources` option of `query()` lists which filesystem settings to load, and an empty array loads no user, project or local settings from disk.

```typescript
import { query } from "@anthropic-ai/claude-agent-sdk";

const result = query({
  prompt: "Analyze this code",
  options: { settingSources: [] }
});
```

An empty array differs from leaving the option out, which loads all three sources as the Claude Code CLI does. Some inputs fall outside what `settingSources` controls and are still read with `[]`. CLAUDE.md project instructions need `"project"` in the list, so this call doesn't load them.